**Trailing `*` in `subject_prefix`**

`subject_prefix` is the field of a Claude API Workload Identity Federation rule that matches a token's `sub` claim. Ending the value with `*` turns it into a prefix match. On EKS, `system:serviceaccount:inference:*` covers every Kubernetes service account in the `inference` namespace, which is appropriate only when all of them should map to one Anthropic service account. In other cases, use the exact `system:serviceaccount:<namespace>:<name>` value without a `*`.